Kofi is laying out secrets for a parking-garage support bot that runs on Claude Models on Google Cloud (Google managed). An onboarding script registers each garage operator, and a separate service answers drivers. He wonders which keys each part needs.

The operator records are user profiles, used to attribute requests to end customers, and two sets of credentials apply. The onboarding script manages profiles, so it uses the credentials of the Anthropic organization that holds them. That organization is on another platform, usually the Claude API, and its credentials are only for managing user profiles.

The service answering drivers keeps authenticating with the cloud platform's credentials, here Google Cloud's, for its requests to Claude.

Amazon Bedrock and Microsoft Foundry split the work the same way: an Anthropic organization's credentials for the profiles, and the cloud platform's credentials for the Claude requests.